A vineyard-management assistant answers growers' questions about a long spray-and-harvest manual. Its developer is writing a helper that turns each "why wasn't my prompt reused?" result into a label, and has planned for two cases.

Cache diagnostics on the Claude API, which compares a request with the one named in `diagnostics.previous_message_id`, needs three. The response's `diagnostics` field can be plain `null`. It can be an object whose `cache_miss_reason` is `null`, meaning the comparison was still pending. Or it can hold a populated `cache_miss_reason` with a `type`. In Python:

```python
def label(response):
    diagnostics = response.diagnostics
    if diagnostics is None:
        return "no reason reported"
    if diagnostics.cache_miss_reason is None:
        return "pending"
    return diagnostics.cache_miss_reason.type
```

The first label is cautious on purpose: `null` covers first turns and requests that never opted in, as well as requests where nothing diverged before the last breakpoint.